`GET /v1/proposals/{chunk_id}` returns the immediate state of one policy proposal in NVIDIA OpenShell (v0.1.2), where the chunk ID identifies an operation that the gateway accepted.

```
GET /v1/proposals/{chunk_id}
```

The response has three fields. `status` is `pending`, `approved` or `rejected`. `rejection_reason` is the reviewer's free-form note and is set only on reject. `validation_result` is the gateway prover's verdict on the chunk and may be empty.